Besides its goal, employee, dataset, hiring and time off tools, the BambooHR listing in the Claude marketplace includes four more tools for Claude: `get-bhr-global-worker`, `convert-remote-currency`, `get-remote-contractor-eligibility-questionnaire-schema` and `calculate-date`. The same listing says that customers hiring through BambooHR's employer of record offering can see global workers through the connection.